A calendar reminder reading "check whether GitHub changed its signing keys" is what the sole operations person at a camping-gear rental shop plans to set up, so that the shop's GitHub Actions jobs keep reaching the Claude API. The reminder is unnecessary.

In Workload Identity Federation (WIF), where a GitHub identity token is exchanged for a short-lived Anthropic access token, GitHub Actions is registered as a federation issuer in discovery mode:

```json
{
  "name": "github-actions",
  "issuer_url": "https://token.actions.githubusercontent.com",
  "jwks": { "type": "discovery" }
}
```

Discovery mode suits this issuer because GitHub makes both its OpenID Connect (OIDC) discovery document and its JWKS, the published set of signing keys, publicly available. When GitHub rotates those keys, Anthropic refreshes them automatically. The same values apply in the Claude Console wizard and in the Admin API.